**A Managed Agents turn that ends after too many tool-use rounds**

Each time the model answers with tool calls and those tools are run, a Claude Managed Agents session (beta, Claude API) counts one tool-use round. The number of rounds is limited, and reaching the limit stops the turn even though every request may have succeeded. The session then records a `session.error` event of type `tool_use_limit_reached_error`. Because a second tool-use limit shares that same type, the type alone does not identify the cause; `message` says which of the two limits was hit.